# Worked example: rescuing workspace files before upgrading self-hosted Claude Managed Agents from 0.16.0

An operator runs self-hosted Claude Managed Agents 0.16.0 on Kubernetes, with autoscaled servers and two environments in the namespaces `cma` and `cma-research`. Some sessions were lost in a restore, and their output is still needed.

Upgrades from 0.16.0 or earlier on Kubernetes can permanently delete the `/workspace` volumes of sessions that were deleted or lost in a restore. The operator therefore starts while the old release is up.

The dispatcher, the component that manages an environment's sandboxes, logs the affected sessions. The operator queries each environment by its namespace:

```bash
kubectl -n cma logs deployment/cma-dispatcher --since=6m \
  | grep "could not check the claim's session" | grep "403 Forbidden"

kubectl -n cma-research logs deployment/cma-dispatcher --since=6m \
  | grep "could not check the claim's session" | grep "403 Forbidden"
```

Every matching line gives a session after `session_id`. One expected session is absent from the first output. Because the dispatcher writes these lines every 5 minutes, the operator waits, reruns the command, and finds it. The needed files are then copied from those volumes with the team's own Kubernetes tools.

In this upgrade, the operator stops the servers. With autoscaling in use, the usual server `helm upgrade` would leave them at zero replicas, so the operator runs it twice back to back. The first run adds `--set server.autoscaling.enabled=false --set server.replicas=2`, and any retry would keep those options. Once the servers report ready, a second run without them turns autoscaling on again, and the count briefly falls to one.